When no person is present to review what a Claude Managed Agents session is doing, a paused tool call still waits for a decision. Such pauses come from configuring the toolset with `permission_policy: { type: "auto" }`. The code that reads the session's event stream handles the request, and in an unattended run its reply should be `deny`. Clearing the pause by approving whatever was asked, with `allow` on each paused call, is ruled out.